**My company buys Claude through Google Cloud. I just ran `claude` and I don't see "Agent Platform" anywhere in the login options. What do I pick?**

Select **3rd-party platform**, then **Google Vertex AI**. Claude Code's login prompt still uses the older Vertex AI name for Google Cloud's Agent Platform, which is where Claude Models on Google Cloud (Google managed) run.

```bash
claude
```

If Claude Code is already signed in, you won't land on the login prompt, so run `/login` inside the session to bring up that same menu. This path is for the Google managed service, where Google operates the models. The Anthropic managed service on Google Cloud is set up differently.